The cost limit that Claude displays ahead of a `/code-review` eval run belongs to that run, and your overall total may exceed it. Claude presents it together with the number of reviews each time a run is about to start. Usage is consumed both by the eval itself and by the earlier work of assembling the test set of past pull requests. These rules apply to `/eval-builder`, which Claude Code provides in public beta.